**The Owner's role in adding connectors on Team and Enterprise plans**

An Owner on a Claude Team or Enterprise plan adds a connector for the whole organization. A connector is an MCP server, such as one listed in the Connectors Directory. After the Owner has added it, members connect to it with their own account. Enterprise plans have one more path: a member whose custom role includes managing the organization's libraries can add a connector too.